**Troubleshooting async tool loops on the Claude Messages API**

These entries apply to applications built from Anthropic's reference Python loop for async tools, the feature where a slow call is answered with a `"running"` `tool_result` and completed by a later result.

**Running work was stopped after a run of API errors.**
The client is created with `max_retries=10`. Those attempts are usually over in under a minute, or later if the API gave a wait time. Once the last attempt fails, or when the SDK doesn't retry that error at all, the loop exits and the `finally` block shuts down the running work. To survive longer outages, catch overload and connection errors yourself and resend while calls are running, pausing between attempts and capping them. A retry loop around the SDK is normally discouraged, but keeping running work alive justifies it here.

**Some text from a response never appears.**
The loop prints only blocks of type `text`. Text returned in a `thinking` block isn't displayed. Separately, confirm that your code stores each response's full `content` in `messages`, since responses can contain thinking blocks.

**No progress output is ever sent.**
The reference loop has no progress updates. Its `take_finished` function, which waits for and gathers results, only knows about finished calls. Teach it to pick up new output from unfinished ones, and change `add_results`, which writes results into `messages`, to match.

**Output from a skipped update went missing.**
Skipping a progress update means sending no request for it. The update's output has to be retained.

**The loop mishandles responses after you added an MCP server or a server tool.**
Server tools, the MCP connector and programmatic tool calling each bring cases that the basic loop doesn't cover. Any request that uses them needs that handling added.